**Does Claude answer the user first and summarize afterwards, or the other way round? I'm trying to get the order straight for threshold compaction.**

The summary comes before the rest of the answer. In threshold compaction, the beta Messages API feature that summarizes older context automatically at a token count you configure, the server works through this sequence:

1. It detects that input tokens have reached your trigger threshold.
2. It generates a summary of the current conversation.
3. It creates a `compaction` block that contains the summary.
4. It continues the response using the compacted context.

All four steps run on the server. Your client's part comes afterwards, when it appends the response to its messages for the next request.